Priya is tidying her Claude Code setup and finds a plugin marketplace, one of the places she installs plugins from, that she added long ago. She plans to remove it and assumes that whatever she configured in its plugins will be waiting if she adds it back later.

That assumption is wrong: removing a marketplace deletes the settings and saved data of its plugins. Claude Code 2.1.327 (November 17, 2026) made this visible by changing the question that `/plugin` asks before removing a marketplace, so that it says the plugins' settings and saved data are deleted.

When Priya opens `/plugin` and chooses to remove the marketplace, she should read that question before agreeing, and hold off if she still needs anything those plugins stored. The same release also stopped a marketplace's page from showing another marketplace's error.